**A required field left blank among 50**

One skipped required field is a possible result when Claude fills 50 PDF form fields using spreadsheet data. It is one of four risks. Claude could also point to a field the form lacks, produce values that clash with each other, or apply an update the wrong way. All four belong to the same situation: an Agent Skill, meaning a bundle of instructions and scripts for Claude, whose workflow has no validation step before execution.